**Q: If my Claude Code plugin has optional add-on features, doesn't each one need its own plugin.json?**

Not in the "Plugin Within Plugin" pattern described by the plugin-structure skill of the plugin-dev plugin. That nested layout has a single manifest, `.claude-plugin/plugin.json`, at the plugin root. Core functionality sits in a `core/` directory with its own `commands/` and `agents/`. Optional extensions go under `extensions/`, where each one, such as `extension-a/` or `extension-b/`, likewise has a `commands/` and an `agents/` directory. The skill recommends the pattern for modular functionality, optional features and plugin families.